**Q: Which Claude models does Magnific run, and in which products?**

As of Anthropic's case study on the company, Magnific runs Claude Opus 5.5 and Claude Sonnet 5.5. The two models power the Magnific Agent and Spaces. The Magnific Agent takes enterprise teams from a creative brief to finished assets in one conversation, with Claude planning the steps, choosing generation models and calling Magnific's image, video, audio and upscaling tools. Spaces is Magnific's node-based creative canvas. Magnific itself is the AI creative platform from Málaga, Spain, that relaunched from Freepik in April 2026 and integrates generative models from many providers.